**Avoiding wasted work in Snowflake**

Running an expensive Snowflake query a second time can be avoided with `RESULT_SCAN(LAST_QUERY_ID())`. Partition pruning comes from filtering on clustering key columns, and clustering keys are what large tables should use in place of traditional indexes. Transient tables suit staging and temp data, while the warehouse should be sized appropriately for how complex the query is. This advice is the Snowflake performance list in the sql-queries skill, found in the Data Analyst plugin of anthropics/knowledge-work-plugins.